When session creation in Claude Managed Agents returns 400 after a field was emptied, check three causes. The model may have been set to `null`, which is never allowed and reports `agent_model_required`. The tools may have been cleared while the session still has skills, which need the `read` tool. Or the MCP servers may have been cleared while the session's tools still include an `mcp_toolset` pointing at one of the agent's servers. These are the exceptions to clearing `model`, `tools` and `mcp_servers` in `agent_with_overrides`, the object that overrides an agent for one session.